**Put `disableRemotePreviewScripts` on the SSH server. Nothing changed. Why?**

It's in the wrong place. The setting, which blocks scripts in HTML previews for SSH and WSL sessions, is read by the Claude desktop app from managed settings. The app doesn't pick it up from the remote machine, and it doesn't pick it up from the WSL distribution either.

Two other things can make it look inert. The terminal Claude Code CLI ignores this key entirely, so testing there shows nothing. And the value matters: unset, which is the default, has no effect, and `false` leaves scripts running. You need `true`, on Claude Desktop v5.1231.0 or later for the Browser pane and v7.37095.0 or later for the file pane.